A newly hired attorney at a hardware distributor can't yet describe the business well and dreads typing out a long company summary before getting any help with AI questions.

She won't need to. Part 1 of the cold-start interview in the ai-governance-legal plugin (Anthropic's claude-for-legal repository) is titled "Builder, deployer, or both?" and takes 3-4 minutes. It begins by asking what the company does, because the playbooks of a SaaS vendor, a hardware distributor and a services firm are completely different. She can paste a link to the company website, its "about" page, its Wikipedia article or its latest 10-K. Alternatively, one sentence will do: what the company sells, to whom, and how (direct sales, channel, marketplace or subscription). The skill notes that the builder/deployer question only makes sense once that context exists.